A price cut of up to 90% per token produced a saving of only about 75% when Anthropic moved its 79 Claude Managed Agents tasks from Claude Haiku 4.5 to Claude Haiku 5.5. The shortfall traces to a small group of very large requests. Roughly 5% of the requests on Claude Haiku 5.5 had prompts above 100,000 tokens, and together they made up 73% of what that model cost. Prompts of that size fall under long context pricing, whose rates are higher.